**My dispatcher switches on `stop_reason`. With server tools enabled on the Claude API, which values mean "the turn isn't finished"?**

Server tools, the ones Anthropic runs, involve two stop reasons that need different handling.

- `pause_turn`: the API was executing tool calls in its server-side agentic loop and paused a long-running turn. Send the paused response back unchanged, with the same tools, and the turn continues.
- `tool_use`: Claude called a client tool, meaning one that your code runs. Execute it and reply with `tool_result` blocks. Such a response can also hold a `server_tool_use` block that has no result, because a server tool requested in parallel with a client tool has not run yet.

A turn that mixes both kinds of tool reports `tool_use`, so route it to your client tool branch.